**Q: A colleague told me that math-olympiad would sooner give up on a problem than guess. True?**

True. The math-olympiad skill in Anthropic's claude-plugins-official repository calls this calibrated abstention. When a problem can't be solved, the skill instructs Claude to say "no confident solution" and to include partial results. The abstention reports what was tried, what was proven (any lemma or partial result that survived verification) and where the argument breaks. The reason is the metric the skill optimizes, which is conditional accuracy rather than coverage. Conditional accuracy asks whether the skill is right when it says "solved," not how many problems it answers. In the skill's words, a wrong confident answer is worse than an honest "couldn't solve it."